The cold-start-interview skill of the privacy-legal plugin (anthropics/claude-for-legal) saves the practice profile it builds to this path, creating parent directories as needed:

```
~/.claude/plugins/config/claude-for-legal/privacy-legal/CLAUDE.md
```

It uses the template at `${CLAUDE_PLUGIN_ROOT}/CLAUDE.md` as the scaffold for the file's sections. The profile exists so that every other skill in the plugin reads from the same understanding. Once the file is written, the skill shows a summary and offers a first task.